The QuickBooks AP aging summary, the accounts payable aging report in summary form, has a trap according to Anthropic's cash-flow-snapshot skill in the Small Business plugin. It nets vendor credits into its aging buckets, and as a result it can show a negative overdue figure. The skill tells Claude to total the rows or use the detail call in place of quoting that summary number.